No warranty of title, non-infringement, merchantability or fitness for a particular purpose accompanies work submitted to Anthropic, PBC for the Anthropic Terraform project, and that list is not exhaustive: express and implied warranties and conditions of every kind are excluded. Two exceptions apply, namely where applicable law requires them or where they are agreed to in writing. Contributions are otherwise delivered "AS IS", as set out in section 6 of the Individual Contributor License Agreement v2.2 in the anthropics/terraform-provider-anthropic repository.